**Q: iQuota Hotels has a "Verified" tag. Does that mean Anthropic built it?**

No. The iQuota Hotels plugin in the Claude marketplace is made by iQuota. "Verified" is its developer tier, and the marketplace explains the label this way: "Verified plugins come from developers whose identity Anthropic has verified." The tag therefore describes a check that Anthropic made on who the developer is, while iQuota remains the maker. In the marketplace, the plugin appears under two categories, Travel and Trips.